**Primary endpoint hypotheses in the clinical-trial-protocol skill**

Anthropic's clinical-trial-protocol skill has Claude state two hypotheses for the primary endpoint in protocol Section 9.1, Statistical Hypotheses. The null hypothesis (H0) is typically that intervention and control do not differ on the endpoint. The alternative (Ha or H1) is typically that they differ, for a superiority trial, or that the intervention is non-inferior to control, for a non-inferiority trial. Claude also states the sidedness of testing, typically two-sided for superiority and one-sided for non-inferiority. The alpha level is 0.05 two-sided or 0.025 one-sided.